For a trade-show kiosk, an architecture-software vendor wants its design assistant to do nothing but chat, with no ability to run commands or touch files. The developer empties the tool list for kiosk conversations and gets a 400 error back.

The assistant is a Managed Agents agent on Claude Platform that also has skills attached. With `agent_with_overrides`, which alters an agent's configuration for one session, clearing `tools` returns 400 when the session's effective `skills` is non-empty, because skills require the `read` tool. Effective skills include those inherited from the agent when the override omits `skills`. Since `skills` can be cleared in full, the kiosk session clears both. In Python:

```python
session = client.beta.sessions.create(
    agent={
        "type": "agent_with_overrides",
        "id": agent.id,
        "tools": [],
        "skills": [],
    },
    environment_id=environment_id,
)
```

A session that needs its skills has to keep `read` among its tools instead.